In Anthropic's Small Business plugin, report-builder delivers a report page after the chat summary and the XLSX workbook. Claude picks the page's format by checking the `Output preference` stored in the owner's `## Business context` block, a shared style guide rule kept in `../../shared/artifact-style.md`. The skill forbids defaulting to a markdown file. The report page is an addition to the summary and the workbook, never a replacement for either.